**Showing whether a startup script succeeded**

Priya maintains an internal coding assistant built on the TypeScript Agent SDK. Her team attached a setup script to the session as a hook, and to learn whether it worked she tails a log file that the script writes. The SDK's message stream already reports this. When a hook finishes executing, the stream delivers an `SDKHookResponseMessage`, with `type: "system"` and `subtype: "hook_response"`.

The message identifies the hook through `hook_id`, `hook_name` and `hook_event`, and carries its `output`, `stdout` and `stderr`. The `outcome` field is `"success"`, `"error"` or `"cancelled"`. `exit_code` is optional, so her code must cope with its absence. `uuid` and `session_id` are also present.

```typescript
import { query } from "@anthropic-ai/claude-agent-sdk";

for await (const message of query({ prompt: "Hello" })) {
  if (message.type === "system" && message.subtype === "hook_response") {
    if (message.outcome !== "success") {
      console.error(message.hook_name, message.outcome, message.exit_code, message.stderr);
    }
  }
}
```